**Customer stays, gets a fresh user profile on Claude Platform. What happens to the workspace the old profile is attached to, and what do I do first?**

That workspace can't be reused for the new profile, because the user profile attached to a workspace can't be changed. The customer needs a new workspace, and files and other data don't move between workspaces.

Start by setting up the new workspace for the new profile and moving the customer's requests to it. The order matters because archiving stops all requests through a workspace and can't be undone. With traffic moved, take what you need out of the old workspace, delete anything you must erase, archive it, and finally delete the old user profile.